Attention, an AI sales platform, integrated three Claude models: Haiku, Sonnet and Opus. Its team selected the model for each task according to two criteria, the complexity of the task and its latency requirements. Anthropic's case study also reports the timeline for the central piece of the work: Attention integrated Claude into its core scoring pipeline in under two weeks.